Before approving a set of Claude Code add-ons for his team, an engineering lead wants to know how far the checking in Anthropic's plugin repository reaches. Some of the add-ons he is considering have their files in that repository, while others are hosted elsewhere on GitHub.

The README of anthropics/claude-plugins-official draws the line by location. The repository's checks cover the plugin folders inside it, and they do not cover plugins hosted in other repositories. For `/plugins`, the folder of plugins developed by Anthropic team members, every folder is checked on each pull request. This holds whether or not `marketplace.json`, the marketplace's listing file, includes that folder. An unlisted folder in `/plugins` is still checked, and a plugin whose files live in another repository is outside these checks. He can sort his candidates by looking at where each one's files are hosted.